Firewalls and software interest Ananya less than people and habits. She coaches runners, builds training plans in Claude Free, and asks whether Anthropic's staff are taught to handle data carefully and whether the company keeps track of its own equipment.

Her question falls under what Anthropic calls organizational security, one of two groups of measures protecting the data of consumer users on plans such as Claude Free, Pro and Max, including Claude Code used from those accounts. All employees receive security and privacy training every year. Anthropic conducts regular security assessments. It maintains comprehensive system inventory management, and it has secure company device management policies. Anthropic describes these as some of its industry-standard measures rather than the full list.